**Q: I'm building a coding assistant that edits files and looks things up online. Which of Claude's tools will I actually have on Amazon Bedrock (`bedrock-mantle`)?**

The file-editing half is covered, and the online lookup through Anthropic's server-side tools is not. Claude in Amazon Bedrock, which serves the Messages API on the `bedrock-mantle` endpoint, supports tool use, including five named tools: the Bash tool, the Browser use tool, the Computer use tool, the Memory tool, and the Text editor tool.

The server-side tools are missing from this endpoint. There are four of them: code execution, web search, web fetch, and advisor. Your assistant can rely on the Text editor and Bash tools, but a design that depends on web search or web fetch won't carry over to `bedrock-mantle`.